An IT technician resets throwaway Windows VMs and runs Claude Code there with the PowerShell tool enabled. To avoid prompts she uses `bypassPermissions`, the permission mode intended only for isolated containers and VMs. She asks Claude to wipe a top-level folder on the `C:` drive, and the command is refused with no question asked.

Nothing is misconfigured. Claude Code denies `Remove-Item` on a system path in every permission mode, `bypassPermissions` included, and it never offers an approval prompt for it. System paths are:

- the filesystem root and its top-level directories
- drive roots and their top-level directories
- the user's home directory

A folder such as `C:\Users` sits directly under a drive root, so it qualifies. Switching modes won't change the result, which leaves the technician to run that particular removal herself in her own PowerShell window.